Browser use gives Claude two views of the same webpage. The structural view covers the accessibility tree, elements, forms, and tabs. The visual view consists of screenshots and viewport coordinates. With both available, Claude can navigate to pages, read them, and interact with them. The browser itself is one that your application runs, and the tool is turned on with a `browser_toolset_20260801` entry in a Claude Messages API request.